An account manager at a catering company, which uses Claude on a Team plan, wants to send menu proposals to clients outside the business. She needs to know who at the company can allow staff to hand out documents by link, and where that choice is made.

The decision belongs to the organization's Owners. Anthropic's Claude changelog entry of Dec 14, 2026 says that on Team and Enterprise plans, Owners decide whether people can share Claude Docs with Anyone with the link, the option under which most new docs open for readers who have no Claude account. The control is named External sharing and is found in Organization settings > Artifacts.

The account manager should therefore take her request to an Owner. Among Team and Enterprise plans, this kind of sharing is available on eligible ones.